**Growth rates and margins without a separate query**

Growth percentages and margins on an equity research tear sheet come from calculation on the raw financial values, such as revenue, gross profit and EBITDA, and not from a query of their own. Claude is directed to work this way when building the three-year Financial Summary. The rule belongs to the equity research reference of the tear-sheet skill in the partner-built S&P Global plugin, which is published in anthropics/financial-services.